**Q: A colleague insists that if an agent's turn is refused, switching to another model is always something my client code has to do by hand. True for self-hosted Claude Managed Agents?**

Not for that setup. On self-hosted Claude Managed Agents, your server can request a fallback model for you when a turn is refused. A fallback model is another model that can take over a refused request, and the feature is called Model fallback. This capability is stated for the self-hosted form of Claude Managed Agents specifically.

Keep your refusal detection in place as well. A refusal ends the turn, the session goes idle, and the `session.status_idle` event reports it, with `refusal` in `stop_reason.type`, in `stop_details.type`, or in both.